**Docked pane and inline dialog: two forms of Claude Code's `/diff`**

The built-in `diff` mod shows a session's uncommitted changes in one of two shapes, depending on whether Claude Code is using its fullscreen layout.

| | Fullscreen layout (docked) | No fullscreen layout (`CLAUDE_CODE_NO_FLICKER=0`) |
| --- | --- | --- |
| Width | Under 110 columns, a line asks for a wider terminal and nothing opens | Opens inline at any width |
| During a turn | From the first docked open until the session ends, runs at once; the transcript line follows when the turn ends | Waits for the turn to end |
| File list | Eight rows | Five rows at a time around the selected one, marked `❯` |
| Viewing a file | Clicking its row puts its hunks at the top | Enter shows its hunks alone |
| Closing | `/diff` again | Escape returns to the list, then closes, leaving `Diff dialog dismissed` |

A hunk is one block of changed lines. In the docked pane the header, file list and toggles hold still. The mouse wheel moves the hunks beneath them three rows a tick, or moves the list one file a tick when it is over a list longer than its eight rows. The keys `ctrl+up`/`ctrl+down` and `opt+up`/`opt+down` scroll the list as well, and `ctrl+x b` advances the comparison base. In a terminal, the docked header reads `/diff to close` when it has room and the prompt has the keyboard.

Background sessions belong in the first column, because they are fullscreen even where the `tui` setting is `default`. `/diff` opens the pane there as it does anywhere, but the pane opens by itself only if the person kept it open before.